Why would a command-line tool's install path change between releases? For Anthropic's `ant` CLI the cause is Go, which requires that once a module reaches major version 2, its path end in the major version. The release that adopted Claude API version `2026-10-21` is numbered 2.0.0, so the module became `github.com/anthropics/anthropic-cli/v2`. Homebrew and release-download users see no difference. A `go install` that keeps the old path gets the latest v1 release with no error or warning.